**Progress output and time series in MCP Inspector load tests**

My command-line load test prints a status line now and then. Can I change how often? I'd also like to see how results change over the run, beyond the one overall summary.

Two separate flags cover this. `--load-progress <sec>` controls how often the MCP Inspector prints its progress line, which goes to stderr, and the default is every `5` seconds. `--load-interval <sec>` additionally reports the run as a time series, split into buckets of the length you give. For example, `--load-progress 10 --load-interval 5` prints progress every 10 seconds and reports 5-second buckets. Both flags require `--load`.